**Briefing: how the enterprise-search plugin's search skill treats many sources, failing sources and a single source**

*Subject.* The `search` skill of Anthropic's enterprise-search plugin, found in the anthropics/knowledge-work-plugins GitHub repository, gives Claude instructions for answering one query from all of a user's connected sources. A source is a tool connected over MCP, such as chat, email, cloud storage, a project tracker, a CRM or a knowledge base.

*Several sources.* Searches across multiple sources are always to run in parallel and never one after another. Claude is not supposed to wait for one tool to respond before querying the next.

*Some sources fail.* One failure is not allowed to block the others. Claude is instructed to present the results that the successful sources returned, then add a note that names the sources it couldn't reach during the search and says the results shown are from the successful sources only. If email returned an error while chat and cloud storage responded, the user would get the chat and cloud storage findings together with a note that email was unreachable.

*One source.* A user who has connected a single tool is still served: the skill tells Claude to provide useful results from that one source.

*Form of the answer.* The skill's notes say, "Synthesize results into answers, do not just list raw search results". They also call for source attribution, and give the reason: users can then dig deeper into the underlying messages, emails or documents.